**An agent needs an order status that only your backend knows**

Imagine a support agent in Claude Managed Agents (beta) that has to check an order in your own system. The lookup code stays with you. Mid-session, Claude decides the lookup is needed and emits a structured request with its chosen arguments. Your application performs the query and returns the answer to the session. This arrangement, in which Claude picks the timing and arguments but doesn't run anything itself, is called a custom tool, and it mirrors user-defined client tools in the Messages API.